**Q: I'm trying Anthropic Sandbox Runtime (srt) on Windows. Is there a config flag that lets sandboxed commands read the tools in my user profile, or does `initialize()` set that up?**

Neither. In srt's Windows support (alpha), the switch is the profile read grant itself: a recorded read permission on your profile's tool directories, kept on disk and normally applied at install. `initialize()` does not create it. When no grant is recorded, because the install skipped it or you removed it with `profile forget`, a session runs exactly as it would without the feature. To see which state you are in, call `SandboxManager.getWindowsProfileRead()`. It returns `'absent'` when nothing is recorded and `'granted'` when the grant is current.